# Troubleshooting proxies in front of Claude Code self-hosted runners

Self-hosted environments, in public beta on Team and Enterprise plans, run Claude Code cloud sessions on runner processes inside your own network. A proxy between those runners and the outside world can cause several distinct failures.

**Symptom: a runner picks up a session, but Claude never answers the first message.** If runners reach `api.anthropic.com` through a proxy, set the proxy to forward the session's `/worker/events/stream` response as it arrives. Longer runner timeouts don't fix this.

**Symptom: `Poll failed` lines that contain `rejecting the malformed poll response`.** The runner polled for work and got a body that wasn't the queue's expected JSON. An intercepting proxy or captive portal serving its own page is one cause. Have the proxy pass `api.anthropic.com` responses through unaltered. Meanwhile the runner discards the response, adds it to the `transport` kind of `claude_code_self_hosted_runner_poll_errors_total`, retries on the failed-poll schedule, and goes on serving live sessions. Runners before v2.1.246 treated the response as an empty queue, which could end live sessions or make the runner exit.

**Symptom: sessions get `502 Bad Gateway` behind an authenticating egress proxy.** The header value comes from `--proxy-authorization-command` or `--proxy-authorization-file`. If that source fails, hits the 30-second timeout, or yields an empty value, the runner answers the connection with `502 Bad Gateway` and logs the reason. The log redacts the command's stderr and never contains the header value. With the command form, run it by hand on the host and check that the complete header value appears on stdout.

**Symptom: the runner exits at startup with `could not start the proxy-authorization listener`.** The runner was unable to open its loopback listener.